Ben wants a couple of extra allow rules for Claude Code in his team's analytics repository, and nobody else needs them. His workaround has been to edit the shared settings file and remember to leave it out of each commit. Last week he forgot.

The place for this is `.claude/settings.local.json`, which holds one user's personal settings for one project. It uses the same JSON format as `settings.json`, so Ben can move his entries over unchanged. The file is gitignored when Claude Code saves a setting to it; personal files like this one should stay out of commits in any case.

It ranks above `.claude/settings.json` and below the `--settings` flag and managed settings. Because most lists, such as `permissions.allow`, merge across files, Ben's rules add to the team's rules.